Typing a colleague's name to find a member, or part of an artifact's name to find that artifact, puts the typed text into a request URL. For a Claude Enterprise organization, that text might be logged outside its customer-managed encryption key (CMEK). The behavior comes from the search boxes that look items up by name, both on the web and in the apps, and the side-menu search panel of the Claude mobile apps belongs to that group.